**Authorizing Claude with a managed GitHub account**

Being signed in to the managed account and holding an active SSO session are the two conditions to meet when authorizing Claude, and nobody has to wait for a separate approval at the enterprise level. The advice matters when repositories fail to show up for Code Review for Claude Code (Team and Enterprise plans). It applies to organizations on GitHub Enterprise Cloud that use Enterprise Managed Users, abbreviated EMU.